An on-call alerting tool written in Go asks Claude to summarize incident reports. Its author has been adding "reply only in JSON" to the prompt and stripping stray text with regular expressions, and he wants to drop that workaround.

Structured outputs replace it by making the Claude API's response follow a JSON schema included in the request. The Claude Go SDK accepts a raw schema as a `map[string]any` in the `Schema` field of `anthropic.JSONOutputFormatParam`. That value is the `Format` of `anthropic.OutputConfigParam`, which goes in `anthropic.MessageNewParams`:

```go
client := anthropic.NewClient()

message, err := client.Messages.New(context.TODO(), anthropic.MessageNewParams{
	Model:     anthropic.ModelClaudeOpus5_6,
	MaxTokens: 1024,
	Messages: []anthropic.MessageParam{
		anthropic.NewUserMessage(anthropic.NewTextBlock(
			"Extract: the checkout service was down and is now fixed.",
		)),
	},
	OutputConfig: anthropic.OutputConfigParam{
		Format: anthropic.JSONOutputFormatParam{
			Schema: map[string]any{
				"type": "object",
				"properties": map[string]any{
					"service":  map[string]string{"type": "string"},
					"resolved": map[string]string{"type": "boolean"},
				},
				"required":             []string{"service", "resolved"},
				"additionalProperties": false,
			},
		},
	},
})
```

Any nested object in the map also needs `additionalProperties` set to `false`.